A security review that records findings per line, a merge conflict displayed in both versions with annotations, and a before/after comparison of a refactoring can each be built as an interactive HTML playground. So can a review of one git commit with line comments, or of a multi-commit pull request with comments at file level and line level. All five appear as example topics in the diff review template of the playground skill, in the anthropics/claude-plugins-official repository.